Two colleagues at an architecture firm both use Claude. Tobias has been asked to show a photo ID, while Wen has never seen such a request, and Tobias wants to know what could have triggered it.

The request is a verification prompt. Anthropic is rolling out identity verification (for individuals) and business verification (for organizations) on Claude for a few use cases, so one person can meet the prompt while another has not. It can appear in three kinds of circumstances: when someone accesses certain capabilities, during Anthropic's routine platform integrity checks, or as part of other safety and compliance measures.

Tobias can finish the process with a valid, physical government-issued photo ID and a phone with a camera, since a live selfie may be requested. If he has questions about the process, the help form in the Claude Help Center reaches Anthropic.